# How to create a project CLAUDE.md in Claude Code

A project CLAUDE.md is a markdown file of instructions that Claude Code reads when each session starts. These steps produce one and confirm that it works.

1. **Generate a draft.** Run `/init` in a Claude Code session. Claude analyzes the codebase and creates a file with the build commands, test instructions and project conventions that it discovers. When a CLAUDE.md already exists, `/init` suggests improvements and does not overwrite it.

2. **Optionally, use the interactive flow.** Set `CLAUDE_CODE_NEW_INIT` to `1` before you run `/init`, either in the `env` block of a settings file or in your shell:

   ```bash
   export CLAUDE_CODE_NEW_INIT=1
   ```

   With the variable set, `/init` works in several phases. It asks which artifacts to set up (CLAUDE.md files, skills and hooks), explores the codebase with a subagent, fills gaps with follow-up questions, and shows a proposal for review before it writes any files. You can leave the variable set, since it only changes how `/init` runs.

3. **Keep the file in a project location.** Either `./CLAUDE.md` or `./.claude/CLAUDE.md` works.

4. **Refine it for the team.** Add instructions that Claude wouldn't discover on its own. The file reaches teammates through version control, so fill it with project-level standards: build and test commands, coding standards, architectural decisions, naming conventions and common workflows. Personal preferences don't belong in it.

5. **Check that it loaded.** Start a new session, run `/context all`, and look for the file in the list under **Memory files**.